**Q: Drafting an email to a customer who holds their own EFS bucket and key. What exact permissions do I request for our role?**

Request four actions for your platform's AWS role. With Enterprise Frontier Safeguards (EFS) on Amazon Bedrock, they let you save the customer-held S3 bucket on that end customer's Bedrock project:

* On the KMS key: `kms:GenerateDataKey` and `kms:Decrypt`
* On the bucket: `s3:GetObject` and `s3:PutObject`, only on `amazon-bedrock-retention-storage-validation/*`

The S3 access is limited to that one prefix, so make the restriction explicit in your email rather than asking for the whole bucket. The end customer is the party who grants this access, since they hold both the bucket and the key.